**Claude Code started hanging right after each response once I added a footer link pattern. I assumed regex matching happened in the background?**

It doesn't. When a turn completes, Claude Code matches the `pattern` of each `footerLinksRegexes` entry (the setting that builds clickable footer badges) against the turn output on the main thread. A slow regex therefore blocks the UI until it finishes.

Check your pattern for nested quantifiers, meaning a `+` or `*` applied to a group that already contains one. A pattern such as `(a+)+$` can take exponentially long against certain inputs and freeze the session. Keep every `pattern` linear and avoid nesting `+` or `*`. An issue-key pattern like this one has no nesting:

```json
"pattern": "\\b(?<key>PROJ-\\d+)\\b"
```